A `search_result` block in the Claude API, used to give Claude citable content, has four required fields. `type` must be the string `"search_result"`. `source` is a string saying where the content came from. `title` is a descriptive title string. `content` is an array of text blocks with the actual content. The `citations` object shown below is optional.

```json
{
  "type": "search_result",
  "source": "https://example.com/article",
  "title": "Article Title",
  "content": [{"type": "text", "text": "The actual content of the search result..."}],
  "citations": {"enabled": true}
}
```